The input JSON schema of a Model Context Protocol (MCP) tool describes the arguments the tool expects, and SEP-1303 (created 2025-08-05) points out its limit. The schema can state a format rule, such as a regex requiring a departure date in dd/mm/yyyy form. It cannot express a programmatic check like "the date must be in the future". As a result, a model can send a syntactically correct date that passes JSON schema validation and still be rejected by the server's own validation.